**Checking which revenue measures are covered**

Dmitri, a fractional finance lead for three software clients, prepares the same monthly revenue sheet for each of them. Before recommending a Claude plugin, he wants to confirm that the measures on his sheet have matching tools.

The tool list for the ChartMogul plugin in the Claude marketplace lets him check. Seven of the tools are named for revenue metrics:

```
ARPA
ASP
CMRR
CMRR_movements
LTV
MRR_and_ARR
MRR_movements
```

Dmitri notes that MRR and ARR share a single tool name, `MRR_and_ARR`, and that two separate tools carry the word "movements": `MRR_movements` and `CMRR_movements`. `ARPA`, `ASP`, `CMRR` and `LTV` each appear under their own names. He compares these seven names against the rows in his sheet, client by client.